The Salesforce Development plugin begins its work when Claude Code is opened in a Salesforce DX project. According to its Claude marketplace listing, it then auto-detects the environment and injects context about the org. From there it assists the developer through three channels: validated skills, the Salesforce CLI (Salesforce's command-line tool), and MCP servers hosted by Salesforce.